**Checking Claude API prompt caching before any traffic exists**

Prompt caching on the Claude API lets a request reuse a previously processed prefix, and the evidence that it works lives in the usage numbers each response reports. An established service can read those numbers from its past traffic. A project with no usage history has nothing to read yet, and the tool for that case is a cache probe.

A cache probe is a scratch script written in the project's own stack. It takes one request that represents the workload and sends it two times. The second copy has to match the first byte for byte. Because the input is held constant, the second call is the one on which a working cache should show a read.

For each of the two calls, the probe prints four usage meters:

- `input_tokens`
- `cache_creation_input_tokens`
- `cache_read_input_tokens`
- `output_tokens`

All eight values are displayed so that a developer can set the first call beside the second, but the verdict rests on just one of them. When `cache_read_input_tokens` on the second response equals zero, nothing came out of the cache, and the script ends with a non-zero exit code.

A passing probe answers a narrow question: whether this request, repeated exactly, reads from the cache. Once real traffic flows, the broader test is the usage on a warmed-up loop, where `cache_read_input_tokens` should dominate regular `input_tokens`.